**Q: Workspace creation for EFS never completed in the Claude Console (Legacy ZDR org). Who can help, and what comes next once it works?**

Contact your Anthropic account team. The same applies if you can't select the **Enterprise Frontier Safeguards** card or your bucket during creation. Once the workspace exists, an organization with a Legacy Zero Data Retention (ZDR) arrangement on Claude Platform on AWS has little left to do. If you want to use your own key, create and register it, then attach it on the workspace's Data retention page (https://platform.claude.com/data-controls/retention). The key is optional, and attaching it is permanent. Finish by checking your setup. Enterprise Frontier Safeguards (EFS) is a beta feature.